A brewery owner sees that the wages in his accounts look far lower than what left for staff in April, and he wants to know what the number should be. The month-end-prep skill in Anthropic's Small Business plugin gives the formula in its payroll cross-check, which runs when Gusto or QuickBooks Payroll is connected.

Net pay plus employer taxes plus contractor wages should appear as the month's payroll expense lines in the ledger. The skill tells Claude to compare that sum with those lines. A difference above 0.50, in the business's currency, is a reconciliation item.

The skill names two usual causes: a run posted to the wrong month, or a payroll journal not yet posted. For the brewer, those are the likely explanations for a gap, for instance an April run recorded under May.